**Briefing: three ways a model can score without doing the work**

*Context.* The eval-audit-and-sweep skill belongs to the "Picking the Right Model" workshop materials from Code with Claude, kept in the `rightmodel` folder of anthropics/cwc-workshops (unmaintained, closed to contributions). Its first phase audits an eval's health before any sweep across models, on the grounds that a broken eval gives confident but misleading numbers and a sweep only compounds the error. Three of its task checks concern shortcuts.

*Annotation artifacts.* These are surface patterns that let a trivial baseline score well: the length of the question, its keywords, or the ordering of multiple-choice options. The skill cites natural-language inference datasets, which famously leaked the label into the wording of one side of the pair, so that a model that never saw the other side scored far above chance. The diagnostic is a no-op or majority-class baseline; a score well above chance means the artifact is at least part of what is being measured.

*Label leakage.* Here the expected answer, or something close to a paraphrase of it, sits where the model can see it. The places to search are the prompt, the few-shot examples, the system message, a tool description and any file the agent can read. Few-shot setups assembled by copying from the golden set are a frequent cause.

*Answers from memory.* A task about a real named entity, such as a specific person, repository, paper or event, may be answerable from the model's parametric memory although it was written to test retrieval or tool use. If the goal is to measure whether the model can do the work, the subjects need to be obscure or synthetic enough that recall alone does not carry the task.